**Q: Warp Agent usage, and Claude's share of it?**

Anthropic's Warp case study reported three figures. Warp Agent, the coding agent that Warp builds for its agentic development environment, had logged 40 million conversations in total. Of the tokens in those conversations, 65% were routed to Claude models, so the percentage is a share of tokens, not of conversations. Separately, Warp processed 55 billion Claude tokens per day on its platform. All three numbers describe Warp's usage as of the case study: 40M conversations as a running total, 65% as Claude's token share, and 55 billion as daily Claude token volume.